**`extra_body`, `extra_headers` and `extra_query` in the Anthropic Ruby SDK**

These three options exist so that power users of the `anthropic` gem can always send what they need. They support a rule in the "Common mistakes" list of CLAUDE.md, the contributor guide in anthropics/anthropic-sdk-ruby: SDK code must not validate, hoist, merge, reorder or drop parts of a request the caller built. Input is transformed only as far as the API spec specifies, and everything else is passed through verbatim. When the request is wrong, the API is left to answer with an actionable 400.